CloudTrail Data events on Claude Platform on AWS include inference, batch, file, skill, model, user profile, and usage and cost report operations. Claude Managed Agents operations are Data events too, with vaults and webhooks as the exceptions. AWS CloudTrail records this class only after you explicitly configure data event logging, and that logging adds CloudTrail charges to your costs.